The CRM behind a photo-studio caption writer tags prospects "not interested" when the billing approval comes back saying the person refused. One tagged studio owner insists she never refused anything.

She may be right. In linked billing on Claude Platform OAuth (beta), a redirect with `error=access_denied` and the `error_description` `the user declined the request` covers four causes:

1. The person clicked **Cancel** on an approval screen.
2. The approval page had no organization to offer, and the person clicked back to the app.
3. The app's **Who can link** setting reads "only" after the developer's organization name, which blocks everyone.
4. The app isn't live, and the person isn't on its **Test users** list.

All four share that wording, so the description can't identify the cause. The accurate tag is "linking didn't complete", and causes 3 and 4 are the developer's to fix.